A coffee roastery hires a freelancer to look after the link between its Claude agent and the roast-log MCP server on its internal network. The owner asks her to swap the link's secret token for a new one, but she can only look at the settings in the Claude Console.

The link is an MCP tunnel, a Claude Platform feature in research preview that routes traffic to MCP servers in a private network. Her account has the developer role, which can view the **MCP tunnels** page and each tunnel's details without changing them. Rotating the token takes the admin role in the organization, and so do creating a tunnel, archiving one and managing its certificates. An organization admin has to perform the rotation, while the freelancer can still read the tunnel's details with the role she has.